Extended thinking is Claude's advanced reasoning feature, covered in the Claude Academy course "Claude with Google Cloud's Vertex AI". It gives the model time to think through a complex problem before it generates a response. Once the feature is enabled, Claude's thinking process is visible, and users can examine it to understand how the model approached their query.